**Missing text after an interrupted turn**

Ingrid's audiobook-script tool uses a beta stream in the Anthropic TypeScript SDK, with `resumption` enabled and the `resumption-2026-10-08` beta. After a reply is cut off, she sees two oddities: asking for the final text fails, and a page built by appending fragments lacks the repeated passage once the turn resumes.

Both follow from how a cut-off content block is handled. `finalText()` leaves that block's text out and rejects if there is no other text, so the call needs a `try`/`catch`. The response that resumes the turn repeats the block, but `text`, `thinking`, `inputJson` and `citation` do not fire for the repeated output. Their snapshots do include it, so Ingrid renders from the snapshot parameter.

```ts
// stream: a beta stream with resumption enabled and the resumption-2026-10-08 beta
stream.on('text', (textDelta, textSnapshot) => console.log(textSnapshot));

try {
  console.log(await stream.finalText());
} catch (error) {
  console.error(error);
}
```